Marisol teaches fourth grade at a school in New Mexico and has been paying for classroom tools out of her own pocket. She wants an AI assistant for her teaching work, but she can't add another monthly bill, and she doesn't know whether she has to wait for her district to arrange something.

Claude for Teachers fits her situation. It is free for verified US K-12 educators through July 30, 2028. That holds on either of two routes: Marisol can sign up as an individual teacher, or her school or district can set up an organization that covers everyone. She doesn't need the district to act first, and if the district does create an organization later, the offering is still free through the same date. The conditions are that she is a US K-12 educator and that she is verified.